**An onboarding guide that is tiring to read**

A draft onboarding guide from Claude Fable 5.1 comes back with lengthy sentences and few paragraph breaks. In some cases this model writes more densely than Claude Fable 5 does. The briefest remedy that tends to help is five words added to the request: "Please remove all mannered prose." The term refers to writing that puts figures of speech where a direct statement would do. Put the line in a user message when possible; it can also go in the system prompt.